An ID that begins with `mcpd_` identifies a connector's listing in the connector directory. In the Claude API's beta Connectors API, Connector Requests and Connector Request Blocks carry it as `directory_connector.id`. To fetch the block that stops an organization's members from asking for that connector, place this string in the URL of Get Connector Request Block, where the path parameter is called `directory_connector_id`. Access is restricted to Claude Enterprise organizations, leaving out Claude Platform (Claude Console) organizations and organizations with HIPAA readiness enabled.